**My session budget ran down faster once I enabled an advisor. I thought budgets only tracked the main agent's tokens?**

Advisor tokens count too. In Claude Managed Agents (beta), consultations with the advisor, the model that the primary thread asks for guidance, draw down a session budget at the advisor model's list price. A budget's amount is in cents, so "500" is $5.

You can find the tokens in two places. The advisor thread's usage reports them, and the session's usage totals include them, so adding the advisor thread's usage to those totals would count it twice.

Later consultations use more input tokens, because each one sends the primary thread's conversation so far. Advisor models aren't available on Amazon Bedrock.